On backward compatibility, SEP-1302 (created 2025-08-05) suggested no major change to the day-to-day work of existing Model Context Protocol (MCP) groups. The proposal formalized Working Groups, which produce deliverables, and Interest Groups, which facilitate discussion, and it set expectations for each. It stated that existing active groups would easily meet those expectations as long as they kept doing what they were already doing.